`/analytics/cost` and `usage_report/messages` answer different same-day questions about Claude API spend. Dollar amounts for today come from `/analytics/cost`, since no legacy usage or cost report holds them, and they should be read only once its `data_refreshed_at` covers both of the periods under comparison. Token counts come from `usage_report/messages`, which a Console organization can read with hourly buckets for the before side and the after side alike.